A QA analyst sets `DISABLE_PROMPT_CACHING_SONNET=1` in Claude Code, runs a session on Sonnet 5, and is puzzled to find tokens still being served from cache. His default Sonnet is Sonnet 5.6, and that explains the result.

`DISABLE_PROMPT_CACHING_SONNET` and `DISABLE_PROMPT_CACHING_OPUS` each cover only the default version of that model. With Sonnet 5.6 as the default, the Sonnet variable leaves prompt caching on for Sonnet 5. The Opus variable is limited to the default Opus version in the same way.

To turn caching off for a version that isn't his default, he sets the variable that applies to all models:

```bash
export DISABLE_PROMPT_CACHING=1
```